**Q: How much detail should a compaction summary give about finished work?**

Quite a lot, if you follow the Claude Cookbook recipe "Session memory compaction." Compaction means replacing a long Claude conversation with a summary, and the recipe's prompt gives that summary a Completed Work heading for actions that were performed successfully. The instruction there is "Be specific," and it names three kinds of detail:

- what was created, modified, or deleted
- exact identifiers, meaning file paths, record IDs, URLs and names
- the specific values, configurations, or settings that were applied

For a coding assistant, an entry like "updated the config" falls short of this format. The entry should give the file's path and the setting that was changed, with its value.